After accepting your platform's enrollment link, an end customer stays in the Verification Portal, where they're able to view the Anthropic programs available to their organization and submit applications. The portal doesn't return them to your product. What tells them the user profile is now connected to their Anthropic organization is a confirmation titled **Profile linked**.